**Too many generated replies to review by hand**

Each week Rosalind's travel agency produces hundreds of model-written itinerary replies, and one colleague spot-checks a handful. Claude can grade another LLM's output for her. A reference answer in the evaluation set of the July 2024 Claude Cookbook guide "Retrieval augmented generation" lays out the method. She gives Claude two things together: the output to grade and a detailed rubric, which is a written list of the criteria a good output meets. Claude is told to evaluate against those criteria and return a simple correct/incorrect judgment.

Rosalind's rubric might require that a reply confirm the travel dates and answer the customer's actual question. Both inputs are needed, since the rubric defines what is being checked. The guide's own recorded evaluation also ended in a binary verdict, with Claude 3.5 Sonnet returning `true` or `false` for each answer.